**Decision Guide: Matching a Weak Metric to a Lever with the performance-report Skill**

Anthropic's Marketing plugin includes a skill called performance-report, which pairs each stage of the marketing funnel with a problem signal and a set of optimization levers, meaning the things a marketer can change.

| If the data shows | The stage is | Levers to consider |
|---|---|---|
| Low impressions, low reach | Awareness | Budget, targeting, channel mix, creative format |
| Low click-through rate (CTR), low engagement | Interest | Ad creative, headlines, content hooks, audience targeting |
| High bounce rate, low time on page | Consideration | Landing page content, page speed, content relevance, UX |
| Low conversion rate | Conversion | Offer, CTA (call to action), form length, trust signals, page layout |
| High churn, low repeat engagement | Retention | Onboarding, email nurture, product experience, support |

The table fits inside the skill's seven-step optimization process. Identify comes first and asks which metrics are underperforming against a target or benchmark. Diagnose then locates the problem in the funnel, at impressions, clicks, conversions or retention, and this is where the middle column helps. Hypothesize proposes a cause from among audience, message, creative, offer, timing or technical factors.

When a row offers several levers, the Prioritize step chooses the fixes with the biggest impact for the least effort. The remaining three steps check the choice. Test designs an experiment to validate the hypothesis, and Measure asks whether the change improved the metric. The final step, Scale or iterate, rolls wins out broadly and iterates on tests that failed or were inconclusive.